"Summarization with Claude" is a Claude Cookbook guide written by Alexander Bricken and published on August 7, 2024. It teaches how to use Claude to condense large amounts of text into shorter, more digestible form while keeping the key information. Its particular emphasis is legal documents, which are often long and tedious to read, especially when they contain a lot of fine print and legal terminology. The examples are written in Python with the `anthropic` package.